Two minutes is how long to wait for the proxy to reload its certificate during a certificate authority (CA) replacement on a Docker Compose Claude Enterprise MCP tunnel. After that, the remedy is to create the proxy and tunnel client containers again. A reload counts only if it is timed after setup ran. The evidence is the line `TLS certificate reloaded` in the `mcp-proxy` log, which you keep rerunning from the deployment directory:

```bash
docker compose logs --since 1h mcp-proxy
```

If you added hosts, each one needs its own copy of the new certificate.